**Q: I'm embedding Zoom meetings in my own app. Is there any way for my code to find out whether Zoom's AI assistant is on and what it can do in that meeting?**

Yes. According to the AI Companion reference in the partner-built Zoom plugin for Claude, which is kept in Anthropic's knowledge-work-plugins repository, the Zoom Meeting SDK provides `InMeetingAICompanionController` for managing AI Companion features inside embedded meetings. Through it your app can check AI Companion's status and see which features are available. That class name is the Android one; iOS, Windows and macOS have controllers under their own names. The same reference lists the access as read-only, so your app cannot enable or disable features through the SDK.